**Am I right that the Anthropic and Asana agents webinar argues against adding AI just to have it?**

That's correct. "How Anthropic and Asana transform work at scale with AI agents," an on-demand webinar on claude.com, lists "Core value over feature chasing" among the things attendees will learn. The position it takes is that focusing on the value of a core use case beats "AI for AI's sake," and the topic is framed as an explanation of why that is so. The argument sits within a session on Claude-powered AI agents that also covers how agents address core enterprise use cases, with Tony Chang of Asana and Janak Sevak of Anthropic as the speakers.